**`Authentication failed`: an opaque message with a reason elsewhere**

`Authentication failed` is the message of the `401` `authentication_error` response that a rejected Claude API Workload Identity Federation exchange can return. The response is opaque, so the deny reason has to be read on the authentication history page of the Claude Console, at `https://platform.claude.com/keys/workload-identity?tab=history`. For tokens from AWS STS, the most common AWS-side cause is an `iss` mismatch: the account's STS issuer URL is not exactly the same as the registered `issuer_url`.